"Which job sent this?" is the question an operations engineer at a community library system keeps asking while reading outbound proxy logs. The catalog service, written in Go, sends most of its Claude requests for search help, but a weekly job also generates reading lists. The engineer wants a marker on every request and a different marker on the weekly one.

With the Anthropic Go SDK, `option.WithHeader` covers both needs. Passed to `anthropic.NewClient()`, it adds the header to every request the client makes. Passed again to a single call with the same header name, it overrides the client-level value for that request.

```go
client := anthropic.NewClient(
	option.WithHeader("X-Some-Header", "custom_header_info"),
)

// params is an anthropic.MessageNewParams value
client.Messages.New(context.TODO(), params,
	option.WithHeader("X-Some-Header", "some_other_custom_header_info"),
)
```

Search requests carry `custom_header_info`, and the weekly call carries the replacement value.